Can a Bundle rule stop Claude Tag from running Git operations on GitHub or from searching the web? In an environment that Anthropic hosts, it can do neither. What Claude may do on GitHub, through Git or through API requests, depends on the repositories that Claude can use. Searching the web happens on Anthropic's servers, beyond any network setting. Both fall among the requests not covered by domain entries, the allow and block rules that Claude Enterprise organizations manage with the beta Claude Tag API and that apply only to traffic through Agent Proxy.